Lena freelances across many client repositories and wanted one rule, set once, to keep Claude Code from reading their `secrets` folders. She put `Read(/secrets/**)` in the deny list of her user settings at `~/.claude/settings.json`. Claude could still read `secrets` in the project she opened next.

In user settings, a single leading slash anchors at `~/.claude`. Her rule blocks `~/.claude/secrets/**` and leaves a `secrets` directory in the project untouched.

For a user-settings rule that applies inside every project, Claude Code needs either a `//` absolute path or a `~/` home-relative path. If Lena keeps her repositories under `~/clients`, this version reaches them:

```json
{
  "permissions": {
    "deny": ["Read(~/clients/**/secrets/**)"]
  }
}
```

A pattern starting with `//` would do the same job from the filesystem root, for projects stored outside her home directory.